# Welcome note for a developer joining a Claude API project

You will be writing code against the Claude API, Anthropic's RESTful API at `https://api.anthropic.com`. Two things have to be in place before any call works: an account in the Claude Console, which lives at `https://platform.claude.com/`, and some way to authenticate.

Nothing needs installing if you only want a look around. The Claude Console includes a playground at `platform.claude.com/playground`, and it lets you try the API in a browser before you write code.

Once you move to an editor on your own computer, sign in with the CLI:

```bash
ant auth login
```

That command is meant for your own machine. Code that runs in CI, or on a server that has an identity provider, should authenticate with Workload Identity Federation instead. Either route can give you an access token if you ever send a direct HTTP request.

A separate case is managing the organization itself. Work done through the Admin API or the Compliance API uses Admin API keys and tokens.

For application code, start from one of Anthropic's official client SDKs. An SDK takes care of authentication and request formatting, and it manages the authentication, `anthropic-version` and `content-type` headers automatically. You also get type-safe requests and responses, streaming support, retry logic and error handling that are already built in, request timeouts, and connection management. Those are pieces you would otherwise write yourself around raw HTTP calls.